`<source>` and `<document_content>` are the subtags placed inside each `<document>` tag when a prompt gives multiple documents to current Claude models, including Claude 4.6 and later models and Claude Haiku 4.5. In the example, the first holds a file name and the second holds the text. Other metadata can have subtags too. The task follows the closing `</documents>` tag.

```xml
<documents>
  <document index="1">
    <source>annual_report_2023.pdf</source>
    <document_content>
      {{ANNUAL_REPORT}}
    </document_content>
  </document>
  <document index="2">
    <source>competitor_analysis_q2.xlsx</source>
    <document_content>
      {{COMPETITOR_ANALYSIS}}
    </document_content>
  </document>
</documents>

Analyze the annual report and competitor analysis. Identify strategic advantages and recommend Q3 focus areas.
```